**`/powerup` in Claude Code**

`/powerup` is a Claude Code command for discovering the product's features. It does this through quick interactive lessons that come with animated demos. Run it from inside a Claude Code session by typing it at the start of a message, which is the only position where Claude Code recognizes a command:

```
/powerup
```